Two tickets reach help desk lead Aaliyah on the same morning. One employee was refused when using a partner agency's Claude for Government account at the office. Another used the same kind of account over a connection that skips the agency proxy and had no trouble. She suspects a bug.

Both results follow the rule behind tenant restrictions in Claude for Government. On each request, Claude for Government compares the authenticated user's tenant against the list of tenant IDs in the `Anthropic-Allowed-Tenant-Ids` header, which the agency's proxy injects. When the header is present and the user's tenant is not on the list, the request is refused. When the header is absent, no restriction applies. The first employee's request carried the header and a tenant that was not listed. The second request carried no header, so there was no list to compare against.